Anthropic is the contact for changes to the seat pool itself in Claude for government. A pool is a billing account's purchased seats, which a tenant administrator divides among the organizations that the account funds. Two requests go to Anthropic: adding more seats to a pool, and adding a new seat tier to a pool.